**New here: can code see and change which repos Claude uses from Slack, or is it UI only?**

Code can do both. GitHub access from Slack comes from a Claude Tag Bundle, and the Claude Tag API's Bundle repositories endpoints get and update a Bundle's repositories. The API is in beta and open to Claude Enterprise organizations only. In the Python SDK, `retrieve` reads the lists and `update` replaces each list you send, dropping entries you omit:

```python
client = anthropic.Anthropic()

result = client.beta.organization.claude_tag.bundles.repositories.update(
    "capp_011CZkZjLP1cWxj5EtMmdgbq",
    repositories=["acme-labs/*", "acme/api", "acme/web"],
)
```

Use an Enterprise Admin API key with `read:claude_tag` to read and `write:claude_tag` to change. Some Bundles change only in claude.ai.